**How much did the plugin add to one case?**

Subtracting a case's no-plugin score from its with-plugin score shows what a Claude Code plugin contributed to that case. The `claude plugin eval` JSON stores this difference in `cases[].aggregates.delta`, but a script must cope with its absence: single-arm cases and cases with non-comparable arms leave it out. The average over runs made with the plugin is in `cases[].aggregates.score`, and the case is identified by `cases[].name`.